Claude Science, the desktop app that runs on the user's machine, has its sessions returned by the Compliance API's local session endpoints at `/v1/compliance/apps/sessions/local`. Responses identify them with `product_surface`, the product identifier, set to `claude_science`. Coverage is in beta and limited to Claude Enterprise organizations. In organizations with HIPAA readiness enabled, Claude Science sessions are not returned.